A procurement lead wants Claude to follow her team's vendor review process, but the engineering backlog is months long. She has written plenty of internal instructions and has never written software.

Claude Cowork plugins, the bundles of skills, subagents and connectors that make Cowork a specialist for a function, are file-based and written in markdown. That makes them portable, version-controllable and editable by anyone who can write a how-to doc. Anthropic's deployment guide says no engineering team is needed to build one.

The guide offers Anthropic's own Legal plugin as its example. A product lawyer built it in an afternoon by pointing Claude at the team's existing memos, risk frameworks and policy documents. The procurement lead's existing process documents are comparable starting material, and her experience writing instructions is the ability the guide says editing a plugin requires.